**Code review: a Python cost function for Claude API responses**

Submitted code, where `pricing` maps a model name to dollars per million tokens:

```python
def cost(usage, model, pricing):
    p = pricing[model]
    return (usage.input_tokens * p["in"] + usage.output_tokens * p["out"]) / 1_000_000
```

**Comment 1.** The arithmetic is right, but the `usage` block has four counts. `cache_creation_input_tokens` and `cache_read_input_tokens` are ignored here. Price cache reads at the rate for the specific model, because it differs by model.

**Comment 2.** Prompt cache writes are priced by TTL, the lifetime of the cache entry. In the Claude Cookbook's August 9, 2026 price snapshot, which is subject to change, a 5-minute write costs 1.25 times the input price and a 1-hour write costs 2.00 times. The split may appear in `usage.cache_creation`. When it is missing, use the aggregate count, which the cookbook prices as 5-minute writes.

**Comment 3.** Advisor iterations, the entries in `usage.iterations` whose `type` is `"advisor_message"`, bill separately at the advisor model's rate.

Suggested revision, with a `"cache_read"` price that you add per model:

```python
def cost(usage, model, pricing):
    p = pricing[model]
    cc = getattr(usage, "cache_creation", None)
    w5m = getattr(cc, "ephemeral_5m_input_tokens", 0) or 0
    w1h = getattr(cc, "ephemeral_1h_input_tokens", 0) or 0
    if not (w5m or w1h):
        w5m = usage.cache_creation_input_tokens or 0
    total = (
        (usage.input_tokens or 0) * p["in"]
        + w5m * p["in"] * 1.25
        + w1h * p["in"] * 2.00
        + (usage.cache_read_input_tokens or 0) * p["cache_read"]
        + (usage.output_tokens or 0) * p["out"]
    ) / 1_000_000
    for it in getattr(usage, "iterations", None) or []:
        if getattr(it, "type", None) == "advisor_message":
            total += cost(it, it.model, pricing)
    return total
```

The recursive call passes `it.model`, so `pricing` needs an entry for the advisor model as well as the main one.